Thinking that continues after a prompt asked for less of it, turns that end with work remaining, nearby bugs reported instead of fixed, quiet stretches of tool calls, ready delegation to subagents, and choppy sentences under a length cap can all appear without any edit to an application's code. They are the behavior differences of Claude Fable 5.2. A team that reuses prompts written for an earlier model should check each prompt against these six points.